**What does a Node function for checking Zoom webhook signatures look like, and which module does it use?**

The example in the Zoom plugin's authentication guide (from Anthropic's knowledge-work-plugins repository) uses the `crypto` module. It wraps the check in `verifyWebhook(req, secret)`, which takes the incoming request and the webhook secret, computes the digest with `crypto.createHmac('sha256', secret).update(message).digest('hex')`, and returns whether the signatures match.

```javascript
const crypto = require('crypto');

function verifyWebhook(req, secret) {
  const message = `v0:${req.headers['x-zm-request-timestamp']}:${JSON.stringify(req.body)}`;
  const signature = crypto
    .createHmac('sha256', secret)
    .update(message)
    .digest('hex');
  
  const expected = `v0=${signature}`;
  return req.headers['x-zm-signature'] === expected;
}
```

The return value is a boolean, so a route handler can reject the request when it is false.